`bigid-security-posture`, a skill in the BigID plugin for Claude, triages BigID DSPM security cases. In its ranking, credential exposure comes above everything else, and the plugin's marketplace listing spells out that category as passwords, tokens, keys and secrets. The listing says to use the skill when a user asks about security posture or DSPM cases.